Ingrid administers developer tooling for an agency of sixty people. She has been emailing instructions asking everyone to switch on typo underlining in Claude Code, and only a few have followed them.

Managed settings solve the rollout. When Ingrid adds `spellcheck` to one of her organization's managed settings sources, spell checking in the prompt input applies to every user who receives those settings:

```json
{
  "spellcheck": { "enabled": true }
}
```

Those users can't turn it off. Claude Code uses the managed `spellcheck` ahead of one from `--settings` or from `~/.claude/settings.json`, so she should be sure the team wants it.

The setting is only half of the setup. Claude Code depends on aspell, hunspell, or ispell being installed and on each person's `PATH`, and underlines nothing when no checker is installed.